**Q: My coordinator agent in Claude Managed Agents hands work to a researcher subagent, and then my session stream goes dead for two minutes. Is something hanging?**

Probably not. In a multiagent session of Claude Managed Agents (beta), the session-level stream previews only the primary thread's text while the model generates it. A subagent's output appears there only after its whole turn has been buffered. When the researcher runs for two minutes, you see nothing from it for two minutes, and its result shows up once the turn finishes. To follow the researcher while it works, stream its own session thread with the `event_deltas` parameter, which previews that subagent's text live. In the Anthropic Python SDK, `event_deltas` on thread streams needs `anthropic>=0.118.0`.